JSON parse errors show up now and then in the logs of a restaurant-reservation agent. The agent streams Claude's replies, joins the fragments of each tool call, and parses them whenever a block closes. Its requests enable Resumable Messages, a beta feature of the Claude Messages API.

With Resumable Messages enabled, a closing event doesn't guarantee a usable block. A `content_block_stop` event, which marks the end of a streamed content block, can carry `incomplete: true`. A block marked this way isn't part of the final `content` of the Message.

The agent should check that flag before doing anything else with the block. When it is `true`, the agent skips parsing the block's tool input, so no booking is attempted from it. If the flagged block is a thinking block, the code shouldn't wait for its thinking signature.